**Oldest-first cleanup and a long editing session**

A comic-lettering app removes its oldest uploaded files whenever a new batch of pages arrives. The developer assumes that an ongoing chat is unaffected, since the server already holds the conversation about page one.

That assumption fails for message threads on the Claude API (beta header `message-threads-2026-08-12`). A thread holds three things: the conversation that the API sends to the model, the `system` and `tools` given in the create request, and a fingerprint of the fixed fields, used to check later requests. Files are held by reference, so the thread has a pointer to page one and no copy of it. Each file that the conversation uses has to stay available for as long as the app uses the thread. Change the cleanup job to skip files that belong to active conversations.